**Q: I pictured the elapsed-time clock in the Claude Cookbook latency recipe ticking live in front of Claude while it generates. Does it update mid-response?**

It does not. In the Python recipe "Multi-agent teams under latency pressure and budgets", the clock is a short text line such as `[elapsed 252s]`, and the harness (your code that calls the Messages API) can add it only between API calls. While a response is being sampled on the server, nothing can be injected. That includes the time taken by any server-side tools that the response runs there. Until the call returns, the agent works from the last clock line it saw, so during a long call its idea of the elapsed time falls behind the team's actual clock.